An IT administrator at a design agency is asked by the web team to switch on Anthropic's automated reviewing and fixing of code changes. Before promising anything, she needs to know whether the agency qualifies.

The product is Claude Ship, and eligibility as announced on November 23, 2026 comes down to three checks. The first is the plan: Claude Ship is available on Claude Team and Enterprise plans. The second is where the code lives, since it covers repositories on GitHub.

The third concerns how the organization is configured. Claude Ship is not available to organizations with Zero Data Retention, the HIPAA configuration, or customer-managed encryption keys. Any one of those three rules an organization out, even on a Team or Enterprise plan with its code on GitHub.